Kenji builds an automation service on the Agent SDK. His agent starts long test suites that run behind the conversation, and some of them hit the default time limit before finishing. He wants more time for those jobs without also making commands that run in the foreground wait longer.

The environment variable `BASH_DEFAULT_BACKGROUND_TIMEOUT_MS`, added in Claude Code 2.1.336, fits this need. It lengthens the default time limit of background shell commands in Agent SDK and cloud sessions. It leaves foreground timeouts alone, which is exactly the split Kenji wants. He sets `BASH_DEFAULT_BACKGROUND_TIMEOUT_MS` for his Agent SDK sessions, so the background test runs get a longer default limit while foreground commands keep the timeouts they had.